**Leaf hash and interior node hash**

The leaf hash identifies one event's entry in the Merkle tree of the beta Access Transparency transparency log (Claude Compliance API). It follows RFC 6962: SHA-256 over a `0x00` byte and then the entry. The entry itself is the version byte followed by the UTF-8 bytes of the canonical JSON. Interior nodes, which join two child hashes, use a `0x01` prefix.

```text
entry    = version byte || UTF-8 canonical JSON
leaf     = SHA-256(0x00 || entry)
interior = SHA-256(0x01 || left || right)
```